So that a reader can pick out the company under review at once, S&P Global's earnings preview draws it as one solid, thick line (border width 3) among thinner dashed competitor lines (border width 1.5). All the lines share a common starting point because each price series is rebased to 100. The figure built this way is the competitor indexed performance chart in the earnings-preview-beta skill's report template, and its helper `createCompPerfChart` rebases each series against its first value:

```js
const base = ds.data[0] || 1;
// ...
data: ds.data.map(v => (v / base) * 100),
```